A pitch slide at a bike-rental startup claims that expert hints from a bigger model will pay for themselves by shortening the coding agent's work. The agent runs on Claude Opus 5.5, and the finance lead asks for evidence.

The design is an advisor pairing on Claude Platform, in which an executor model works the task and consults a second, advisor model. On Anthropic's internal agentic-coding benchmark, advice from Claude Fable 5.1 barely lowered the cost of a Claude Opus 5.5 executor at `high` effort. The executor cost $1.36 USD per attempt, against $1.38 for Claude Opus 5.5 alone at `high`. The consultations cost another $1.55 per attempt.

For this pairing, the slide should show the advice as added spend, justified by accuracy (90.1% against 88.4% alone at `high`) rather than by savings.